A month after rolling out a Claude workflow to her school's office staff, Nadia has a pile of mixed comments and no clear way to sort them.

Anthropic's Complete Guide to Building Skills for Claude calls skills living documents and says to plan on iterating based on feedback. It groups the signals three ways. Undertriggering shows up when the skill doesn't load when it should, users enable it manually, or support questions ask when to use it. Overtriggering appears when it loads for irrelevant queries, users disable it, or people are confused about its purpose. Execution issues include inconsistent results, API call failures and users needing to make corrections.

Nadia sorts her comments. Staff switching the skill on by hand points to undertriggering, while a secretary correcting its output each week is an execution issue, so she revises the skill for both.